A user may have connected one Google account to Claude while a different one is active where a Google Docs, Sheets, or Slides file is displayed beside the chat. Claude points out the mismatch and offers to switch. The displayed account comes from the browser's existing sign-in on Claude on the web, and from a sign-in that Claude requests on Claude Desktop. It matters because the live-editing pane cannot show a file without a Google session.